Manual setup of Claude Code for Google Cloud's Agent Platform (formerly Vertex AI), which uses environment variables in place of the login wizard, begins by enabling the Agent Platform API in the Google Cloud Platform (GCP) project. Two `gcloud` commands do this, with `YOUR-PROJECT-ID` replaced by the real GCP project ID:

```bash
# Set your project ID
gcloud config set project YOUR-PROJECT-ID

# Enable Agent Platform API
gcloud services enable aiplatform.googleapis.com
```